**Skills in Claude for Financial Advisors**

Claude for Financial Advisors, Anthropic's plugin for advisors, includes skills that cover five areas of work. Those areas are meeting prep, portfolio rebalance reviews, estate and tax briefs, post-meeting follow-up, and compliance review. The skills are one of the two parts of the plugin, which also bundles new connectors to portfolio platforms, customer relationship management (CRM) systems and planning tools.